**Q: How does Claude actually show me the Canva designs it makes for my shop so the previews don't vanish?**

The canva-creator skill in Anthropic's small-business plugin gives Claude two main routes and one fallback. The first route is to let the native Cowork carousel render the tool result automatically. The second is to export each design via `POST /exports` and embed the permanent export URL in the response. As a final fallback, Claude links to the design's permanent edit URL:

```
https://www.canva.com/d/{design_id}
```

The skill rules out embedding the thumbnail URLs from `design.canva.ai` that come back in Canva's autofill response, since its gotchas file says those expire within minutes and show up as broken placeholders.